**Three spending problems on the Claude API and the technique for each**

If the same long context goes out with many requests, the remedy is prompt caching, enabled in the Python SDK with `cache_control={"type": "ephemeral"}`. If a simple job like positive/negative classification runs on `claude-opus-5-6` at $4.00 per 1M input tokens, the remedy is choosing the right model, here `claude-haiku-5-5` at $0.10 per 1M input tokens. If the input cost of a request must be known in advance, the tool is token counting through `client.messages.count_tokens()`.